**How do you page through uploaded files in Claude's Files API without the beta header? My old code used `before_id`.**

Without `files-api-2025-04-14`, both `before_id` and `after_id` return a 400 error, so that loop has to be rewritten. The list response also changes from `{ data, has_more, first_id, last_id }` to `{ data, next_page }`.

You have three options. Take the `next_page` cursor from each response and pass it back as the `page` query parameter. Or let the SDK's auto-pagination helpers follow the cursor for you. Or, when you already know which files you want, pass up to 100 IDs as `ids[]` query parameters. An `ids[]` request always returns a single page and can't be combined with `page` or `limit`.